**Q: We maintain a lot of widgets in CorralData. If I connect Claude, is there a tool aimed at changing many of them, or only one at a time?**

There is a bulk tool. The CorralData connector for Claude lists five widget tools, and `bulk_update_widgets` is one of them, alongside the single-widget `update_widget`. The full widget set on the Claude marketplace listing is:

```
list_widgets
get_widget
create_widget
update_widget
bulk_update_widgets
```

Widgets are one of the three kinds of CorralData objects, along with boards and datasets, that the listing says Claude can read and write through the connector. A related tool, `validate_widget_query`, also appears in the connector's tool list.